A photo-archive organizer running `claude-opus-5-6` lists a photographer's folders with a client-side Bash tool, then uses the Claude API's code execution tool to work out duplicates. Now and then the second step refers to a variable or file that exists only on the photographer's machine.

The code execution tool runs in Anthropic's sandboxed container and the Bash tool runs in the developer's own environment, so nothing crosses over by itself. The system prompt should say so, and should say how to hand results across:

```text
When multiple code execution environments are available, be aware that:
- Variables, files, and state do NOT persist between different execution environments
- If you need to pass results between environments, explicitly include outputs in subsequent tool calls rather than assuming shared state
```

Under these instructions, the folder listing is to be written into the input of the code execution call itself, rather than referenced as if it were already in the sandbox.